**Sales playbook: before promising ZDR or Enterprise Frontier Safeguards on a Claude-based product**

Use this when a deal involves offering an end customer (a person or company using Claude through our platform) more than our standard plan. Several options depend on Claude Platform user profiles, the per-customer records that let Anthropic attribute API requests to one end customer.

**The deal includes zero data retention (ZDR).** Check the model first, because the rules apply to certain models. On those models, requests for end customers who get ZDR from us require user profiles, and we need ZDR terms before offering ZDR in promptable offerings. Our Anthropic account team can tell us whether the terms requirement covers the models we offer and by what date profiles must be set up.

**The deal uses standard data retention.** No ZDR terms are needed for any model offered this way.

**The deal includes Enterprise Frontier Safeguards, or ZDR on those certain models.** Ask engineering to classify each offering before anything else. The classification determines how many user profiles we need.

**The customer's users can't steer the model.** If the end users, the people outside our company who use the product, cannot direct or prompt the model, no profiles get created until we have asked the account team.

**None of the special cases apply.** For an end customer who doesn't get ZDR from us on certain models and doesn't use an Anthropic program through our platform, profiles are required if Anthropic has told us that our platform must use them. When we haven't been told, or a part of the product is unclear, the question goes to the account team. A company with no account team asks Anthropic support.